Before shipping a campground finder, its developer wants a unit test for the moment Claude tries one more online lookup than the app allows. The test needs a realistic fixture, and a mocked HTTP failure would be the wrong one.

The app caps Claude's web search tool on the Messages API with `max_uses`, which limits searches in a single turn. When Claude calls the tool directly more often than allowed, the response still has status 200 and contains an error block like this:

```json
{
  "type": "web_search_tool_result",
  "tool_use_id": "srvtoolu_a93jad",
  "content": {
    "type": "web_search_tool_result_error",
    "error_code": "max_uses_exceeded"
  }
}
```

The code `max_uses_exceeded` means that the maximum number of web search tool uses was exceeded, and failed searches count toward that limit. The fixture covers direct calls only: if Claude exceeds the limit from code execution, the code execution run ends with an error instead.